Routine browsing tasks that a model solves reliably can still have a long cost tail, where some runs cost far more than most. On 10 such BrowseComp problems, Claude Fable 5 alone averaged $11.99 USD per run in Anthropic's measurements. Handing work to one Claude Sonnet 5 worker under Claude Fable 5's direction brought the average to $6.45 USD, roughly half, with a measurement band of about 20% on the delegated numbers. On the Claude Platform, this multimodel arrangement is called the orchestrator strategy.